Claude's Compliance API exists for compliance, audit, and governance work. It gives code access to an organization's Claude activity, chats, files, projects, sessions in Claude apps, and users. No caller sees all of that automatically, because the type of the credential and the scopes it carries set what it reaches. The customer type matters as well: Claude Enterprise and Claude Console customers can read the Activity Feed, the stream of activity events, while chats, files, projects, sessions, and the user directory are covered for Claude Enterprise organizations.